Board meeting prep is the task that the executive-assistant agent in anthropics/agent-sdk-workshop performs when you press Enter without typing anything. A different request, such as "Prep me for the Ironvane Freight Systems call on Thursday.", can be typed in its place. Either way, the agent is the Chief of Staff breakout, and you start it from the repo root with this command:

```bash
./workshop breakout chief-of-staff
```